**If I call `unwrap()` on a Managed Agents webhook, do I still have to check the timestamp and parse the JSON myself? We also have non-Python services.**

No to both. `client.beta.webhooks.unwrap()` handles three jobs for a delivery from Anthropic: it verifies the HMAC signature, rejects payloads more than about 5 minutes old, and returns the parsed event. In Python with Flask:

```python
event = client.beta.webhooks.unwrap(
    request.get_data(as_text=True),
    headers=dict(request.headers),
)
```

Give it the raw request body and the untouched headers. It reads the `whsec_` signing secret from `ANTHROPIC_WEBHOOK_SIGNING_KEY`. For your other services, look up the `beta.webhooks.unwrap` binding in that language's SDK and use it, and don't hand-roll verification. Deduplicating retries on `event.id` remains your handler's task.